A git-sourced Claude Code plugin can go from version `unknown` to a value such as a 12-character commit ID once three things are refreshed in order. Claude Code itself comes first, because v2.1.302 and later clone in a format that lets it read the commit. Its copy of the marketplace catalog comes next, since that copy carries the commit for plugins inside the marketplace repository. The plugin's recorded version is rewritten last. For a plugin listed as `formatter@my-marketplace`:

```shell
claude update
claude plugin marketplace update my-marketplace
claude plugin update formatter@my-marketplace
```

Confirm by reading the `Version:` line in `claude plugin list`.